Felix builds tools for a video studio, and his MCP server runs on each editor's own machine. It now has to sign in to an online asset library through the browser, and he asks whether it can stay local.

It can, but the auth reference of the `build-mcp-server` skill in Anthropic's mcp-server-dev plugin calls the setup fragile. A local stdio server does OAuth by opening a browser, catching the redirect on a localhost port and storing the token in the OS keychain. That breaks in headless or remote environments, every user must redo the flow, and there is no central token refresh or revocation.

The advice is to lean hard toward remote HTTP when OAuth is required. If Felix must ship local plus OAuth, `@modelcontextprotocol/sdk` includes a localhost-redirect helper, and MCPB, which packages a local server with its runtime, is the right packaging so that the runtime is at least predictable.